**`anthropic_external_key`: limits on deletion**

`anthropic_external_key` can be deleted by `terraform destroy` under one condition: no workspace uses the encryption key. Archived workspaces count as users just as active ones do. Because attaching a key to a workspace is a one-way step, the attachment can't be undone to clear the condition. To have the Anthropic Terraform provider stop managing the key, write a `removed` block that contains:

```hcl
lifecycle { destroy = false }
```